# Comparison: three behaviors that Claude Code 2.1.287 revised

Each item below sets the behavior of Claude Code 2.1.287 (October 1, 2026) against a neighboring version.

**Effort level after an automatic model switch**
When a message is flagged, Claude Code can switch to another model automatically. Before this release, the session took the new model's default effort level. Version 2.1.287 kept the effort level that the user currently had.

**Web requests in SDK sessions**
A message in an SDK session can be sent with priority "now". Earlier, such a message canceled a web fetch or web search that was running. With 2.1.287, the fetch or search continued to load in the background.

**Filtering the agents view**
The agents view is where sessions are listed. Version 2.1.287 added the `n:<text>` filter, which checks the text against both session names and tasks:

```
n:migration
```

That filter finds sessions whose name or task matches "migration". The release also made a filter reveal matches in collapsed sections, and Enter opened the first match. Here the useful comparison is with the next version. In 2.1.288 (October 2, 2026), Enter was changed to open the session whose name matches best rather than the top row, so the first-match behavior belongs to 2.1.287.